**How to take a due diligence task from data to deliverable with Anthropic's Financial Analysis Solution**

Anthropic's Financial Analysis Solution (FAS) gives financial institutions data integrations and specialized tools for building financial services agents. The steps below show one way to match those parts to a due diligence task.

**Step 1: Gather the deal and company data.** Use the FAS integrations with Daloopa, Morningstar and PitchBook. They allow an agent to pull deal comparables, financial metrics and industry benchmarks automatically.

**Step 2: Choose a research pattern.** The Agentic Research Workflows in FAS are pre-configured patterns, and they exist for equity research, credit analysis and portfolio optimization. These patterns combine web search, document analysis and quantitative modeling. Select one if the task involves one of those three kinds of work.

**Step 3: Start from a prepared prompt.** The Financial Prompt Library holds prompts for DCF (discounted cash flow) modeling, comparable analysis, earnings interpretation and risk assessment. Anthropic calls these prompts "battle-tested" and says they encode best practices from leading financial institutions. For the deal comparables pulled in step 1, the comparable analysis prompts are the matching category.

**Step 4: Produce the deliverable.** The Native Office Integration lets an agent manipulate Excel models directly and generate PowerPoint presentations. According to Anthropic, this eliminates manual data transfer between AI insights and deliverables.